# Questions about the "was removed" image line in Claude Code

**What does `API Error: an image in the conversation could not be processed and was removed.` mean?**

The API refused an image somewhere in the conversation. An image beyond the size or dimension limits is one possible cause.

**What are the dimension limits?**

They apply to the longest edge. A single image can measure up to 8000 pixels. With more than 20 images in context, the API accepts 3000 pixels.

**The line shows up on every turn, and Claude ignores my new screenshots. Why?**

Check your Claude Code version. Before v2.1.299, a long conversation with many images could lead Claude Code to remove the images you attached last and leave the one that was over the limit. The `was removed` line then repeated turn after turn, and your new images went unseen by Claude. Updating Claude Code is the remedy for an image error that keeps returning.

**I attach images in VS Code while Claude is still working. Does that matter?**

It did before v2.1.299. Attached images normally get resized, but on those versions, images attached while Claude was working skipped that step in VS Code, the Desktop app, and the Agent SDK. The API received them at their original size, which caused repeated image errors in long conversations.

**Are those two v2.1.299 problems the same fault?**

They are listed as two separate causes of repeating errors. One concerned which image Claude Code removed, and the other concerned images that weren't resized before being sent.